Priya teaches evening coding classes and prefers showing working software to showing slides. She would like to demonstrate Claude live at local gatherings every month, but she hesitates to pay for the API usage out of her own pocket.

Claude Community Ambassadors, the people who lead local Claude communities in Anthropic's program of that name, receive monthly API credits from Anthropic to power their demos. The credits support a part of the role that Anthropic calls "Build and experiment": Ambassadors run live demos, prototype ideas and share what they know with their community. The stated aim is for them to stay sharp and teach from experience. As an Ambassador, Priya could prototype an idea, run it live in front of her group and explain what she learned, using the credits she gets each month.